Data to upload from Python may be a file on disk, bytes in memory, or a binary file-like object, and the Anthropic Python SDK has an input form for each. A path goes in as a `PathLike` object, for example `pathlib.Path`. Bytes go in a `(filename, content, content_type)` tuple. A file-like object goes in as `BinaryIO`. All three forms work for file upload parameters, such as `file` on `client.files.upload`:

```python
from pathlib import Path
from anthropic import Anthropic

client = Anthropic()
client.files.upload(file=("file.txt", b"my bytes", "text/plain"))
client.files.upload(file=Path("/path/to/file"))
```